Claude Tag removes two chores from working with Claude: switching back and forth to a separate Claude chat window, and copying and pasting material so that Claude has the context it needs. Neither is required, because Claude Tag puts Claude in a channel of the team's workspace, such as Slack, where it is already following the conversation. It is available for Team and Enterprise accounts.